**Q: So close! My GitHub Actions run reaches the MCP Registry step and then fails with "Package validation failed". What's it unhappy about?**

That message directs you to the underlying package. When publishing to the MCP Registry (in preview) fails with "Package validation failed", verify two things.

First, confirm that your package was successfully published to its package registry, such as npm or PyPI. In the example workflow for an npm-based server, that is the `npm publish` step, which runs before `./mcp-publisher publish` and needs an `NPM_TOKEN` secret containing your npm token.

Second, confirm that the package has the necessary verification information. A successful upload to npm or PyPI covers only the first check, so look at both before you try again.